**Where network, file and search-binary settings go in the TypeScript Agent SDK sandbox**

Three kinds of sandbox configuration in the TypeScript Agent SDK live in nested objects of `SandboxSettings`, and all three are `undefined` until you supply them in the `sandbox` option of `query()`. Restrictions on reading and writing files form a `SandboxFilesystemConfig` and go under `filesystem`. Network rules form a `SandboxNetworkConfig` and go under `network`. A custom ripgrep binary for sandbox environments is described by a required `command` string and an optional `args` array, with the shape `{ command: string; args?: string[] }`, and it goes under `ripgrep`.